A freight broker's rate-quoting agent on the Claude API runs `claude-sonnet-5-5` with thinking and prompt caching. Its developer was about to write a side store for Claude's reasoning, assuming that caching covered only tool output. That store isn't needed: thinking blocks are cached with the tool results that follow them. In these messages, the `thinking` block is cached along with the `tool_result` after it:

```json
[
  {
    "role": "assistant",
    "content": [
      { "type": "thinking", "thinking": "", "signature": "EqMBCkYICxIM..." },
      {
        "type": "tool_use",
        "id": "toolu_01CswdEQBMshySk6Y9DFKrfq",
        "name": "get_lane_rate",
        "input": { "lane": "Chicago to Denver" }
      }
    ]
  },
  {
    "role": "user",
    "content": [
      {
        "type": "tool_result",
        "tool_use_id": "toolu_01CswdEQBMshySk6Y9DFKrfq",
        "content": "2 carriers available"
      }
    ]
  }
]
```

The assistant message has to go back whole, with its blocks in their original order. The `thinking` setting should also stay fixed until Claude gives its full response, since changing it between a tool call and its result makes cached messages miss.